**Who shows up as the actor when a script denies a connector request, and what scope lets me see that event?**

The key itself does. When an Enterprise Admin API key approves or denies a connector request, or sets or removes a block, the Activity Feed records the write in that key's organization with the key as an `api_actor`. A write that changes nothing is the exception and leaves no activity.

To read the feed, use a key holding either `read:compliance_activities` or `read:org_audit`.

The writes go through the Admin API's Connectors API and need the write scope for connector requests. That API is in beta for Claude Enterprise, requires `anthropic-beta: ce-connectors-2026-09-16`, and isn't available to organizations with HIPAA readiness enabled.